**Is this a bug? I said to bold the key terms in chapter one of a five-chapter manual, and Claude Opus 4.8 left the other four untouched.**

It is expected behavior. Claude Opus 4.8 interprets prompts literally and explicitly, and it does not silently generalize an instruction from one item to another. You named chapter one, so the bolding stopped at chapter one. This literal reading is strongest at lower levels of the effort parameter, the setting that trades capability for speed and cost.

The remedy is to state the scope explicitly. Anthropic's example wording is:

```text
Apply this formatting to every section, not just the first one.
```

For your manual, say that the key terms should be bolded in all five chapters.